**Q: I'm fairly new to the Anthropic Python SDK. I want the limits one workspace inherits from our organization, and I was about to write a paging loop. Do I need one?**

A plain `for` loop is enough, since iterating over the result fetches further pages automatically. Pass the workspace ID and `include_inherited=True`, which adds inherited values to the workspace's overrides:

```python
import anthropic

client = anthropic.Anthropic()

rate_limits = client.organization.workspaces.rate_limits.list(
    "wrkspc_01JwQvzr7rXLA5AGx3HKfFUJ",
    include_inherited=True,
)

for entry in rate_limits:
    for limit in entry.limits:
        if limit.source.type == "organization":
            print(entry.group.type, limit.type, limit.value)
```

Every limit exposes `limit.type`, `limit.value` and `limit.source.type`. This call uses the Rate Limits API, part of the Admin API, and the default client reads the Admin API key from `ANTHROPIC_API_KEY`.